**Decision guide: does the Migration to AWS plugin fit your situation?**

Migration to AWS (`migration-to-aws`) is listed in the Claude plugin marketplace on claude.com. The questions below help determine whether it suits a given case.

**Which provider are you on now?** The listing names two supported starting points for a move to Amazon Web Services (AWS): Google Cloud Platform (GCP) and Heroku.

**Have you already decided to move?** A prior decision is not required. The plugin looks at your current provider's usage, geography and billing data, then estimates and compares AWS services and pricing. Its recommendation may be to migrate, or it may be to keep using your current provider.

**Does the tool cost anything?** The listing describes the plugin as a no-cost tool.

**Will the AWS prices it uses stay the same?** Not necessarily. They are based on current published pricing, and the listing cautions that this pricing may vary over time.

**What does it leave behind?** The plugin may generate a folder named `.migration`, which contains comparison data and migration execution data. Two options are open afterward. If you are finished with it, you may delete the folder upon completion. If you go ahead with the move, you may use the folder to migrate to AWS.